Residents point their phones at a piece of rubbish, and a recycling app tells them which bin it goes in. Claude has to see the picture and then answer in a fixed format that the app can parse. The developer confirmed the first ability and assumed the second came with it.

The Claude Models API treats these as separate capability flags. Vision is reported at `capabilities.image_input.supported`, and structured outputs at `capabilities.structured_outputs.supported`. An app that depends on both tests both. In the Python SDK, where `capabilities` may be `None`:

```python
m = client.models.retrieve("claude-opus-4-8")
if caps := m.capabilities:
    usable = (caps.image_input.supported
              and caps.structured_outputs.supported)
```

For Claude Opus 4.8 (`claude-opus-4-8`), both flags are `true`, shown in the raw JSON as `"image_input": {"supported": true}` and `"structured_outputs": {"supported": true}`. A different model needs its own lookup.